Claude Sonnet 5.6 holds the position of latest Sonnet model on Claude Platform, and Claude Haiku 5.5 holds the same position in the Haiku line. Both come with documented breaking changes and documented behavior differences. Claude Haiku 5.5 additionally brings new features, which its "What's new" page lists next to the breaking changes and behavior differences. The matching page for Claude Sonnet 5.6 covers feature support along with its breaking changes and behavior differences.